**The memory tool**

The memory tool is a client-side Claude API tool that lets Claude store information and retrieve it across conversations. It works through a memory file directory. Within that directory Claude can create, read, update and delete files, and those files persist between sessions, so something written during one conversation can be read back in a later one.